Between the moment a request arrives at the Claude API and the moment Claude reads the prompt, the API can take particular content out of the conversation history. A developer who wants this can tune the handling of tool results and the handling of thinking blocks separately, because the two strategies are configured independently. Those strategies are `clear_tool_uses_20250919` and `clear_thinking_20251015`, and together they make up the server-side approach to context editing, a beta feature.